A voice-driven tutoring app has to answer almost immediately, so its developer runs Claude Opus 4.8 at the `low` level of the effort parameter, the setting that trades intelligence for speed and lower token spend. Quick vocabulary questions go fine, but word problems with several steps come back with rushed reasoning.

Moderately complex tasks at `low` effort carry some risk of under-thinking on Claude Opus 4.8. The usual remedy for shallow reasoning on complex problems is to raise effort to `high` or `xhigh`. When latency forces effort to stay at `low`, as it does here, targeted guidance in the prompt is the alternative:

```text
This task involves multistep reasoning. Think carefully through the problem before responding.
```

The developer can add these lines to the prompt for the word problems, which tells Claude Opus 4.8 that the task needs care while effort remains at `low`.